**`issuer_id`, `target` and `workspace_id` on a federation rule**

`issuer_id`, `target` and `workspace_id` tie an Anthropic federation rule to its issuer, service account and workspace. In a rule for an Azure Kubernetes Service (AKS) workload, they appear with `name` and `match` (omitted below) and with example values for scope and lifetime:

```json
{
  "issuer_id": "fdis_...",
  "target": {
    "type": "service_account",
    "service_account_id": "svac_..."
  },
  "workspace_id": "wrkspc_...",
  "oauth_scope": "workspace:developer",
  "token_lifetime_seconds": 600
}
```

`token_lifetime_seconds` applies to the Anthropic access token that the exchange returns, which the SDK refreshes. It does not describe the Microsoft Entra token.